**`bypassPermissions` mode and critical-path removals in Claude Code**

`bypassPermissions` mode runs almost everything without asking, but a critical-path removal, meaning a dangerous delete such as `rm -rf ~`, is an exception. In the terminal the default is to ask for your approval, and that prompt can show a two-minute countdown from v2.1.281 on. A permission prompt raised by an in-process teammate or by a subagent started in the background carries no countdown. In the VS Code extension's chat panel and in the Desktop app, the default is denial unless a `PermissionRequest` hook allows the command.